A game studio's release engineer, Hana, runs her pipelines on GitHub Actions. She wants the studio's Anthropic organization to trust the tokens those pipelines receive and is looking for a configuration to start from.

The documentation for the Anthropic Terraform provider, which is in public beta, uses exactly this case as its example for `anthropic_federation_issuer`, the resource that registers an external OIDC identity provider trusted for the RFC 7523 jwt-bearer grant:

```terraform
resource "anthropic_federation_issuer" "example_federation_issuer" {
  issuer_url = "https://token.actions.githubusercontent.com"
  name       = "github-actions"
}
```

The example sets only the two required arguments. `issuer_url` is `https://token.actions.githubusercontent.com`, and it must match the `iss` claim of the JSON Web Token exactly. `name` is the slug `github-actions`, which must be unique within Hana's organization.